**Why does example Java code for Claude Managed Agents dig into `_json()` for an event id? And what must I import to copy it?**

Session events come in many variants, such as agent messages, tool uses and status changes, and `id` is a field that cuts across them. Java code reads this cross-variant field from the event's raw JSON value, so no `isAgentMessage()`-style check is needed first.

```java
import com.anthropic.core.JsonValue;
import java.util.Map;
import java.util.Optional;

Optional<Map<String, JsonValue>> obj = past._json().orElseThrow().asObject();
String id = obj.orElseThrow().get("id").asStringOrThrow();
```

In this snippet `past` is an event from `client.beta().sessions().events().list(session.id()).autoPager()`. The first statement turns the raw value into a map of `JsonValue` entries, and the second extracts `"id"` as a string. `JsonValue` is the Anthropic SDK class, while `Map` and `Optional` come from `java.util`.